**Q: I assumed the FDE App plugin in the Claude marketplace was only a connector to an outside service with nothing else bundled in. Is that right?**

No, the FDE App plugin bundles more than that. It does include a connector, named "Fde App", which connects to fde.digitaloperationsinstitute.com. Alongside it, the marketplace listing shows six named components: consult, help, map, plan, scope and start. By the listing's descriptions, start sets up the company and takes the first evidence, map records how the company really runs, and plan decides what to change. The scope component specifies and rolls out a change, consult answers questions from the company's saved library with the document cited, and help explains what FDE App can do and what to do next. The full contents are therefore one connector plus six components.